**Q: In my experience agents drift from their instructions on very long jobs, and big builds always need many rounds of fixes. Is Claude Fable 5 any different from Claude Opus 4.8 here?**

It improves on Claude Opus 4.8 on both counts. The first gain is long-horizon autonomy: Claude Fable 5 stays productive over extended periods and completes goal-directed runs lasting multiple days, with strong retention of its instructions throughout long, complex tasks.

The second is first-shot correctness, meaning getting the result right on the initial attempt. Early testers reported that Claude Fable 5 implemented in a single pass systems that used to need days of iteration. That improvement applies to complex problems that are well specified, so write the requirements out clearly when you want a one-pass result.